Five minutes after Amara rolled out a shared rule file, a critical page arrived claiming that the process starting her Claude Code workers was gone. It was running fine, and the page never cleared.

Amara operates a Claude Code self-hosted environment (public beta on Team and Enterprise plans) whose orchestrator starts on-demand runners as sessions queue. The alert was `ClaudeOrchestratorAbsent`, which has this expression:

```text
absent(claude_code_self_hosted_orchestrator_connected{namespace="claude-runners"})
```

It needs fitting to each deployment. She replaces `claude-runners` with the orchestrator's namespace and copies the alert for each further namespace that runs an orchestrator. If her targets have no `namespace` label, she removes the matcher, because otherwise the alert fires after 5 minutes and stays on. The same false alarm occurs on any Prometheus server that doesn't scrape the orchestrator, so she leaves the alert out of those servers' rule files.